**Comparison: Meta and TikTok coverage in Adspirer Social Ads**

Adspirer Social Ads, a paid social agent that can be added to Claude from the Claude marketplace, works on two advertising platforms. The table compares what its listing names for each.

| | Meta Ads (Facebook and Instagram) | TikTok Ads |
|---|---|---|
| Read tool | `meta_ads_read` | `tiktok_ads_read` |
| Write tool | `meta_ads_write` | `tiktok_ads_write` |
| Other tool carrying the platform's name | `get_meta_campaign_performance` | None listed |
| Pixel covered by tracking audits | Meta Pixel | TikTok Pixel |
| Live competitor ads available | Yes | Yes |

Those five tools are half of the ten that Adspirer Social Ads exposes. The other five have no platform in their names: `activate_ad_accounts`, `competitor_ads_research`, `get_connections_status`, `get_tool_schema` and `get_usage_status`.

Competitor ads research is built in and applies to both platforms. Any brand's live ads can be pulled from the public ad libraries, letting the user see what creative and which angles are running and then brief new concepts in response.

Conversion-tracking audits also reach across both. Besides the two pixels, they include the Conversions API. The listing gives the reason for them as "so you know the numbers are real before you act on them."

The approval model is stated for the product as a whole. Adspirer holds full read and write access to campaigns and plans, launches and runs them autonomously, but a new campaign always starts in a paused state. Strategy and approvals remain with the user, and the listing states that nothing goes live without that person.